Delegate-driven state, in the Zoom plugin's video-sdk iOS design guidance, is state updated by Zoom Video SDK delegate callbacks, which the SDK emits and which flow back into the app's Session Store / Coordinator. The guidance makes it the sole basis for drawing participant tiles: "Render participant tiles from delegate-driven state only." The Zoom plugin is a partner-built Claude plugin in the anthropics/knowledge-work-plugins repository on GitHub.